A video-editing app lets Claude start an export through a custom tool, and exports take a long time. The developer wants to answer the call immediately with a "still working" reply instead of holding everything until the file is ready. The app's other tools already run through the SDK's automatic loop.

On Claude Platform this pattern is an async tool: a slow tool call answered right away with `status: "running"`. The SDK tool runner (beta), the helper that calls the API, executes tool functions and feeds results back to Claude, doesn't support async tools. Although the runner is the usual default for custom-tool agents on the Messages API, this agent is an exception. To make the export tool async, the developer writes the agentic loop by hand, so the app's own code calls the API and answers each tool call.